**`request_timeout_ms` in the Claude Agent SDK for TypeScript**

`request_timeout_ms` is a request timeout option for MCP (Model Context Protocol) servers in the Claude Agent SDK for TypeScript. Version 0.3.198 added it to the `mcp_set_servers` control request. The option is per server, so each MCP server named in that control request can carry its own value rather than sharing a single one.